**`tracer.in_span` around Anthropic Ruby SDK calls**

`tracer.in_span("summarize_issues")` runs a Ruby block inside an OpenTelemetry span, a record of one operation, named `summarize_issues`. Here `tracer` is your application's OpenTelemetry tracer. An Anthropic Ruby SDK call placed in the block, such as sending a session event to the Claude API, is nested under that span, so your span contains the SDK span and the SDK span contains the API span.

```ruby
tracer.in_span("summarize_issues") do
  # ... send the session event ...
end
```